Anthropic's SDK includes two built-in protections for long Claude API requests. First, it validates non-streaming Messages API requests to confirm that they are not expected to exceed a 10-minute timeout. Second, it sets a socket option for TCP keep-alive. Developers building a direct API integration can configure TCP socket keep-alive themselves, and on some networks doing so reduces the impact of idle connection timeouts.